"Common Drift and Breaks" is the Scribe troubleshooting guide in the partner-built Zoom plugin of the anthropics/knowledge-work-plugins repository. Scribe is Zoom's AI Services product for transcribing files and stored media. The guide's first entry covers authentication that fails even though the credentials look correct, and it names four likely causes: the wrong credential pair was taken from the portal, the JWT has expired, Build-platform credentials were mixed with non-Build Zoom app credentials, or a valid-looking key/secret pair is not authorized for AI Services Scribe.